If a validation pipeline cannot tell a known binder from a scrambled sequence, its scores are not evidence about new designs. Anthropic's binder-gauntlet skill (anthropics/life-sciences repository) builds a rule on that claim: positive and negative controls go through each protocol before the designed binders do, using an identical pipeline, and both sets of numbers are shown side by side. This control step is check A3. It happens early in a campaign and is repeated whenever a protocol is used for the first time, so that every later number has a reference.